While cleaning up after a bad Okta configuration, Leila, operations lead at a nonprofit, learns that several caseworkers spent days in their own no-cost Claude accounts instead of the organization's workspace. She wants those accounts gone and no repeats.

These are rogue free accounts, a side effect of an Okta SSO/SCIM email mismatch, in which SCIM provisioning and single sign-on send Claude different emails. The mismatch affects Enterprise plans and Console organizations using SCIM provisioning. If organization creation wasn't restricted before the fix, some people may have created free personal Claude accounts. Leila contacts Claude's Support team to have them removed.

For prevention, she enables "Restrict organization creation" in her organization's Identity and access settings. That setting stops unprovisioned people from creating free accounts. With it on, a blocked person sees a clear error instead of landing on a personal account.